**Getting Claude from the Apple App Store, as reported in 2024**

Readers of Anthropic's support article on its revised Consumer Terms of Service, which took effect on May 1, 2024, also learned of a way to carry Claude around with them. The distribution channel named was the Apple App Store, and what they could get there was Claude as an iOS app.